**The custom tool finished on my side, but the agent hasn't moved**

*My worker ran the lookup that the agent requested and logged a perfectly good answer. The Claude Managed Agents session still shows idle, with `stop_reason: requires_action`. What step did I miss?*

The session has not received the answer yet. With a custom tool call, your application is responsible for handing the result back, and the event for that is `user.custom_tool_result`. Send it to the session's events endpoint, `POST /v1/sessions/{id}/events`, using the ID of the waiting session. The state you see is consistent with this: a session can stay idle with `stop_reason: requires_action` while it is blocked on a `user.custom_tool_result`. The same stop reason also appears when a session is blocked on a `user.tool_confirmation`, so check which kind of tool event is pending.